Only some tool calls in a Claude Managed Agents session stream wait on the client, so a Java handler has to find the paused ones. Each tool-use event reports its evaluated permission, and the Anthropic Java SDK exposes it as `call.evaluatedPermission()`. The call is paused when that value `.equals(...)` an `Optional` holding `ASK`, a constant of `BetaManagedAgentsAgentEvaluatedPermission`, imported from `com.anthropic.models.beta.sessions.events`.

```java
if (event.isAgentToolUse()) {
    var call = event.asAgentToolUse();
    if (call.evaluatedPermission().equals(Optional.of(BetaManagedAgentsAgentEvaluatedPermission.ASK))) {
        System.out.println("Waiting for a decision on " + call.name());
    }
}
```